**My PermissionRequest hook used to flip Claude Code into acceptEdits after approving, and in Claude Desktop the mode now stays the same. Did I get the entry wrong?**

Possibly not. The permission update entry for changing the permission mode has the type `setMode` and two fields, `mode` and `destination`:

```json
{ "type": "setMode", "mode": "acceptEdits", "destination": "session" }
```

Accepted modes are `default`, `auto`, `acceptEdits`, `dontAsk`, `bypassPermissions`, `plan`, and `manual`, which is another name for `default`.

Starting with Claude Desktop v5.1231.0, Claude Code disregards a `setMode` entry from a hook in local sessions and in SSH sessions to macOS or Linux. If you're in one of those sessions, let the hook approve the request and then pick one of the permission modes that Desktop lists.